**When `mv`, `rmdir` or a save by rename fails in Claude Code's macOS sandbox**

Write access alone may not be enough to move files, remove directories or save a file by renaming it. On January 6, 2027, Claude Code 2.1.361 made `mv`, `rmdir` and rename-based saves fail inside the macOS sandbox if the writable folder is also denied for reading. The fix is to list the affected folder in the `sandbox.filesystem.allowRead` setting.